Vladislav Tankov, AI Director at JetBrains, described the company's results with Claude in Anthropic's JetBrains case study, which names no model version. "Claude consistently outperformed other models in our coding applications," he said. He added: "When we implemented it for in-editor code generation, we achieved 100% syntactically correct code on multiple datasets—something we hadn't seen with any previous model."